**Databricks, Dust and Genspark**

Databricks, Dust and Genspark are listed in the Powered by Claude directory on claude.com. Databricks provides a unified analytics platform for big data and machine learning, which organizations use to process and analyze large datasets. Dust is building AI assistants for work that automate workflows and provide insights across various business functions. Genspark describes itself as an all-in-one AI workspace with tools including AI Slides, AI Sheets and AI Docs, and its stated vision is the 3-day workweek.